The periodic worktree sweep in Claude Code removes old worktrees (separate git working directories) that Claude created for subagents and background sessions, and it also clears stale locks. When Claude Code set a lock for a session and that session's process has since exited, the sweep releases it. A killed background session therefore doesn't leave its worktree locked for good. The release covers only Claude Code's own locks: one that you placed yourself with `git worktree lock` is never released by the sweep.